**Q: My prospect is also evaluating a rival vendor. I figured Claude's deal prep stops at whatever is in my CRM, so competitor research is on me, right?**

It doesn't have to be. During sales preparation you can ask Claude to search the web for the competitor's current positioning and messaging, then produce a comparison document. Ask it to cover three things: where you genuinely win on this buyer's priorities, how to differentiate yourself without attacking the other vendor, and specific language for handling "how are you different from them?" questions. Name the competitor in your prompt so that the head-to-head guidance centers on the company your buyer is weighing against you.